**Q: I've been reading a null `recommendation` on the claude-for-manufacturing intake form as "still waiting on customer answers." Sound right?**

That reading is mistaken. Under the intake form contract in Anthropic's claude-for-manufacturing plugin, a null recommendation means the skill could not score at all, not that it is waiting. The `recommendation` field (`bid`, `no_bid` or, from version 7, `partial`) is never withheld because questions are open. The `customer-inquiry-intake` skill scores on what is known and marks the result `recommendation_provisional: true`. Alongside it, `would_change_recommendation` names the specific answers that would move the recommendation.